`additionalMarketplaces` and `allowedMarketplaces` are aliases for two Claude Code plugin marketplace settings: the first stands for `extraKnownMarketplaces` and the second for `strictKnownMarketplaces`. On Claude Code v2.1.232 or later, an alias is read exactly as the canonical key is, in any settings file that accepts the canonical key. Earlier versions ignore the aliases. Keep the canonical spelling in any file that older versions also read, such as a managed settings file for a fleet with mixed Claude Code versions.